A finance team has a report generation Skill working on claude.ai and now wants an application built on the Claude API to use it. The API will not have that Skill until someone uploads it there separately, and later updates have to be managed on each side independently. The same separation exists between the API and Claude Code, in both directions. The underlying rule is that custom Agent Skills do not sync across surfaces.